A communications coordinator has weeks of drafts sitting in tasks on her laptop. Her organization, which has the HIPAA configuration applied, is about to move conversations to the cloud, and she assumes her old local tasks will simply wait for her.

They may not. Turning on unified Claude doesn't pause the cleanup on members' computers. Claude Desktop still permanently deletes Cowork (local mode) tasks that stay inactive for longer than `cleanupPeriodDays`, a Claude Code setting that is 30 days by default. Running or opening a task counts as activity.

Before an Owner turns on unified Claude, administrators should ask members to copy any work they need out of their task folders, which sit in `local-agent-mode-sessions` in the Claude Desktop data folder. The copies go to a location that the organization's records policy allows.